Needing HIPAA readiness does not force an application back to standard buffered streaming, the mode in which the Claude API buffers and validates each tool parameter value before sending it. The unbuffered alternative, which lowers the time to the first fragment of a large parameter, carries the HIPAA status Eligible on `/v1/messages`. That alternative is fine-grained tool streaming, switched on per tool with the `eager_input_streaming` field.